**Q: I'm new to this and assumed condensing an agent's history needs a chain of prompts. What does a simple summarizing request to Claude look like?**

One request is enough for a minimal version. The sample compaction function in the Claude Cookbook (published March 20, 2026) makes a single Python `client.messages.create` call with `max_tokens=1024`. Compaction here means replacing a conversation with its summary.

```python
resp = client.messages.create(
    model=model,
    max_tokens=1024,
    messages=[
        {
            "role": "user",
            "content": (
                "Summarize the following agent transcript, preserving key "
                "decisions, facts learned, and open threads. Be concise.\n\n"
                f"<transcript>\n{transcript}\n</transcript>"
            ),
        }
    ],
)
```

The variable `transcript` holds the conversation rendered as plain text, wrapped in `<transcript>` tags after the instruction. What a summary retains depends on this prompt, and overly aggressive compaction can lose context whose importance shows up only later.